Before adding a live view of a helper agent, the developer of a furniture shop's product-description generator budgets two days for a second parser, assuming helper output uses another format.

That parser is unnecessary. In Claude Managed Agents (beta), the preview events `event_start` and `event_delta` look the same on a session thread stream as on the session-level stream. The accumulate-and-reconcile pattern carries over as is:

1. Note the `id` announced by `event_start`.
2. Append each delta's text at `(event_id, index)`.
3. Swap in the buffered `agent.message` when it arrives.
4. Close leftover previews on `span.model_request_end`.

The code is reused, but the state is not shared: run one accumulator instance per stream connection. With the session stream and one thread stream open, the shop's service runs two accumulators, or two `previews` dictionaries in the Python SDK, where the developer keeps that map.